The optional charts in the Task 4 chart index of the initiating-coverage skill (equity-research plugin, Anthropic's financial-services repository) number ten, each tagged `[OPTIONAL]`:

- chart_19: customer acquisition trends
- chart_20: unit economics evolution
- chart_21: product roadmap timeline
- chart_22: geographic expansion map
- chart_23: R&D investment trends
- chart_24: sales and marketing efficiency
- chart_25: working capital trends
- chart_26: debt maturity schedule
- chart_27: ownership structure
- chart_35: analyst price target distribution

They can be added to the 25 required charts for a total of 26–35.